Being able to interact with a chart or diagram right inside a chat comes from how it was made. In the beta feature on Claude web and desktop, visuals are generated using HTML and SVG, and that is the reason a user can work with them as well as look at them. The Claude Help Center's name for the feature is Custom visuals in chat.